**`settings.read`: when the debug log has no explanation**

A `settings.read` hook lets a Claude Code mod return values when Claude Code reads settings. If a returned key has no effect and no `settings.read` line in the debug log accounts for it, examine the mods that run before yours for a `settings.read` hook that changes the same key. Turn off the mod you find, or ask your administrator to if your organization deployed it. When no hook changes the key, set it in a settings file.